A plain agent ID, passed as the `agent` argument of `client.beta.sessions.create()` in the Python SDK, is the shortest way to start a Claude Managed Agents session. Agents are versioned, and the bare string resolves to the latest version at the time the session is created. The call also names the environment, which is the template for the container where the agent's tools execute.

```python
session = client.beta.sessions.create(
    agent=agent.id,
    environment_id=environment_id,
)
```